`academy_enrollment` is the value of the `type` field on each object that the Admin API's Claude Academy enrollments endpoint returns. Such an object, called an enrollment, pairs one member with one course. The courses live on Claude Academy, the site at academy.claude.com where Anthropic teaches how to use Claude. The endpoint serves Claude Enterprise organizations without HIPAA readiness enabled.

```json
{
  "type": "academy_enrollment",
  "id": "acen_01HXYZABCDEFGH",
  "course_title": "Claude Code 101"
}
```

The object above is shortened to three of its fields.